`diagnostics`, as it appears on a response `Message` from the Claude API, takes one of three forms. It reports the outcome of cache diagnostics, which compares a request with the previous one to explain prompt cache misses.

- `null`: diagnostics was not requested, it was a first turn with nothing to compare, or nothing diverged before the last breakpoint.
- `{"cache_miss_reason": null}`: the comparison had not finished when the response was serialized.
- `{"cache_miss_reason": {...}}`: a reason is attached, either naming the first divergence or stating that no comparison was produced.